A market-research agent written in Ruby sometimes gets a response that stops before the work is finished, marked `pause_turn`. The developer's workaround is to send a filler message saying "please keep going", which clutters the history.

Her agent runs on the SDK thread helper for message threads, the beta Claude API feature that holds a conversation on the server so each request carries only new messages. The helper resumes a `pause_turn` response when its send method is called with no messages at all, so the filler is unnecessary. In Ruby:

```ruby
thread.send_message()
```

The method name varies by SDK language. Ruby uses `send_message()`, Go and C# use `Send()`, and the other SDKs use `send()`. In each case, leaving the messages out is how she tells the helper to resume the paused response.